Windsor.ai for Organic Traffic, a plugin in the Claude marketplace, shows Google Search Console data, according to its listing. That covers clicks, impressions, CTR (click-through rate) and position, each by query and by page. The listing also names branded and non-branded queries, along with clicks from Google's generative AI features, which it gives as AI Overviews, AI Mode and Discover.